**Q: Our users type a display label for each integration they add, and I was going to pass that label as the MCP server `name` when calling Claude. Any risk?**

A: There is one. In the MCP connector (beta flag `mcp-client-2025-11-20`), the Messages API feature through which Claude calls tools on a remote MCP server, server names should be short and limited to ASCII letters, digits, hyphens and underscores. A name outside those rules can return a 400 on Claude Opus 5.6 and Claude Sonnet 5.6.

Free-form labels tend to include spaces, punctuation or non-ASCII characters, so generate a separate identifier such as `crm_server-2` for the request. Use that same string as `name` in `mcp_servers` and as `mcp_server_name` in the `mcp_toolset` entry, since the two must match.